**Q: Couldn't the coding agent in "Ship Your First Managed Agent" simply copy the solutions folder, or tweak the checker until it passes?**

Its instructions rule out both. The `AGENTS.md` for this workshop, in Anthropic's anthropics/cwc-workshops repository, lets the coding agent edit `agent.py` only, plus a few optional-change files (the prompts, the memory seed and the postmortem skill) when the learner asks. Four files are fixed: `provided.py`, `state.py`, `check.py` and `cleanup.py`. The checker is therefore off limits.

As for the `solutions/` directory, `AGENTS.md` calls it the answer key and says not to open it. The coding agent is meant to work from two things instead: the stub comments in `agent.py` and the installed `anthropic` package.